A build engineer named Tomasz wrote a script that starts a fresh Claude Code runner on demand. It pastes the values it receives straight into a Kubernetes manifest. A reviewer asked what happens when one of those values is malformed.

His script is a `spawn-runner` hook, which the orchestrator of a self-hosted Claude Code environment uses to start on-demand runners. His runners will sit behind the self-hosted Agent Proxy, which is in public beta, and the hook should follow three practices:

1. Before a value goes into a manifest or a command, check its shape. This applies to every value that the hook writes.
2. On a failure, print a fixed message.
3. Keep the failure retryable.

Tomasz adds a shape check ahead of each substitution and replaces his variable error output with constant text.